A market-research agent using Claude Sonnet 5.5 sometimes chains many searches and page reads without saying anything, even though the interface displays its progress notes. Analysts close the tab, assuming it stalled.

The harness, meaning the code that runs the tool loop, can prompt an update. Have it count consecutive tool-calling steps in which the user receives neither text nor a progress update. Once several have passed in a row, five for example, append a one-turn reminder after the latest tool results. On the Claude API, send it as a turn-scoped system message, which is in beta. Wording like this works:

```text
The user hasn't heard from you in a while: say in a few words what you're doing, then continue.
```

Give up after two or three reminders if the turn stays quiet, and keep each one in the history on later requests.